Jamal launched a food truck last month. So far his records are a shoebox of receipts and a bank app, and he has never used accounting software. He assumes he would need an existing account and weeks of preparation before any tool could help.

The Intuit QuickBooks Plugin for Claude has a path for people new to QuickBooks. During setup, Jamal can create his company and connect his bank. According to the listing on claude.com, Intuit QuickBooks then "starts categorizing and analyzing your transactions right away." The order is short: add the plugin to Claude, create the food truck's company as part of setup, and connect the business bank account.